Release 3.0.0 is a dividing line in the leak response for research preview MCP tunnels in Claude Enterprise. The rule applies when the tunnel's page says "Use connect tokens for this tunnel" or shows a **Beta token**. If you have to check a tunnel that runs a release before 3.0.0, ask your Anthropic account team for the check. Revoke no certificate until then.